Writing a Go service that charts which files Claude reads in an automotive supplier's Claude Code sessions, a developer declares the tool arguments as a map, and decoding fails on every record. The data comes from the Compliance API's local session messages endpoint, which serves Claude Enterprise transcripts of sessions run on users' machines. There, a `tool_use` block has the fields `id`, `name`, `input` and `truncated`, and `input` is a string holding encoded JSON:

```json
{
  "type": "tool_use",
  "id": "toolu_01AbCdEfGhIjKlMnOpQrSt",
  "name": "Read",
  "input": "{\"file_path\":\"tests/auth_test.py\"}",
  "truncated": false
}
```

The struct field should be a string, decoded in a second step. That step is safe only when `truncated` is `false`. An input cut by `tool_use_input_max_bytes` (10,000 bytes by default) is no longer valid JSON, so the service should skip it or refetch the transcript with a higher cap.